**When the server doesn't confirm a Claude Code sign-out**

Signing out of Claude Code involves revoking the login, and the server may fail to confirm that step. A release on November 16, 2026, version 2.1.326, addressed the case for terminal users in two ways: the revocation was attempted again, and an unconfirmed result produced a message naming the place to revoke it. Both behaviors were added to the `/logout` slash command and to `claude auth logout`.